**Q: We're a tribal court clinic, and none of the practice areas in Anthropic's legal-clinic plugin describe us. Do I just pick whichever is closest?**

No. The cold-start interview skill tells Claude to invite you to describe the clinic in your own words: what it does, who it serves, its jurisdictions and forums, and what the work looks like. Claude is then to build the profile from that description and flag which template fields were filled, adapted or left empty because they don't apply.

Tribal court is one of the skill's named examples, alongside international human rights, military justice, environmental justice, entrepreneurship/transactional, appellate-only and mediation/restorative-justice clinics. The skill gives its reason: "A profile built from a forced fit is worse than a sparse profile built from what's actually true."